**Annotated listing: a thinking-summary stream in Python**

People trust a recommendation more easily when they can see how it was reached. On the Claude API, a streamed thinking summary serves that purpose: a summary of Claude's thinking is displayed while it arrives, and the answer comes after it. The listing below uses the Anthropic Python SDK with Claude Opus 5.6.

```python
import anthropic

client = anthropic.Anthropic()
prompt = "Is a 6-pack at $9 or a 10-pack at $14 the better price per item?"

with client.messages.stream(
    model="claude-opus-5-6",
    max_tokens=16000,
    thinking={"type": "adaptive", "display": "summarized"},  # note 1
    messages=[{"role": "user", "content": prompt}],
) as stream:
    for event in stream:  # note 2
        match event.type:
            case "content_block_start":  # note 3
                print(f"\n[{event.content_block.type}]")
            case "content_block_delta":  # note 4
                delta = event.delta
                match delta.type:
                    case "thinking_delta":
                        print(delta.thinking, end="", flush=True)
                    case "text_delta":
                        print(delta.text, end="", flush=True)
```

1. The `thinking` parameter holds two keys here. `type` selects adaptive thinking, and `display`, which sits beside it in the same dictionary, is set to `"summarized"` to ask for the summary. `display` is not passed as a separate argument to `client.messages.stream`.
2. The loop reads events one at a time and acts on only two values of `event.type`.
3. A `content_block_start` event announces a new block of the response. Its `event.content_block.type` says what kind of block is beginning, and the program prints that value in brackets as a label.
4. A `content_block_delta` event carries the next increment of content in `event.delta`. The inner `match` prints summary pieces and answer pieces from their own fields.

Claude can skip thinking for a request, so a run of this program may print only the `[text]` label and the answer.